Unquoted keys like those in `{role: user, content: "Hello, Claude"}` are valid input for the Claude Platform CLI, because its structured flags parse relaxed JSON or YAML and don't demand strict JSON. That value is what a user hands to the `--message` flag when sending a first message to `claude-opus-5-6` from a terminal. The `ant` subcommand that does the sending is `messages create`:

```sh
ant messages create --max-tokens 1024 --message '{role: user, content: "Hello, Claude"}' --model claude-opus-5-6
```